A systems administrator at a furniture retailer wants an inventory of the hookups to outside tools that his organization has. He is writing it in Rust and also hopes to edit entries from the same screen.

The inventory half fits the connectors resource in the Anthropic Rust SDK, at the beta path `client.beta().organization().connectors()`. Its `list(ConnectorListParams)` method sends `GET /v1/organizations/connectors` and returns `Page<BetaConnector>`. For a detail view, `retrieve(ConnectorRetrieveParams)` sends `GET /v1/organizations/connectors/{connector_id}` and returns one `BetaConnector`. The editing half has no match on this resource: those two `GET` calls are its only methods of its own, with no create, update or delete beside them.

```rust
// params: ConnectorRetrieveParams
// returns BetaConnector
client.beta().organization().connectors().retrieve(params).await
```